Ravi tests software for a team whose app calls Claude through Vertex AI and displays the model's reasoning. He knows the reasoning sometimes comes back encrypted, but he cannot reproduce that case. He has been trying odd prompts at random, hoping one will set it off.

There is a direct way. With extended thinking, Claude returns a `redacted_thinking` block in place of raw thinking text when internal safety systems flag its thinking process. During development, Ravi can force a redacted response by including this special trigger string in his message:

```
TRIGGER_REDACTED_THINKING_46C9A13E193C177646C7398A98432ECCCE4C1253D5E2D82641AC0E52CC2876CB
```

He sends a request with extended thinking enabled and that exact string in the message, then watches how the app treats the redacted block. The test confirms that the team's error handling works correctly before the app encounters redacted content in production.